**Q: How often do MCP's Core Maintainers meet? Someone told me it's a closed-door thing a couple of times a year.**

That description misses on frequency and leaves out the public notes. The Core Maintainer group of the Model Context Protocol (MCP), which steers the specification and overall project direction, meets every two weeks to discuss proposals and the project. Notes on proposals should be made public.

The "couple of times a year" figure may be a mix-up with the in-person schedule. Separately from the meetings held every two weeks, the Core Maintainer group strives to meet in person every 3 to 6 months. That in-person interval is an aim that the group works toward and not a fixed guarantee.